A language-tutoring app reuses a long lesson plan across student turns, and its developer wants a dashboard showing the real prompt size and whether reuse is working.

With prompt caching on the Claude Messages API, the response's usage splits input across three fields:

```text
total_input_tokens = cache_read_input_tokens + cache_creation_input_tokens + input_tokens
```

`cache_read_input_tokens` counts tokens retrieved from the cache. `cache_creation_input_tokens` counts new tokens written to it. `input_tokens` covers the uncached remainder after the last cache breakpoint, the final `cache_control` marker. Adding all three gives the prompt size.

To judge the caching strategy, the dashboard tracks the first two fields over time. In the Python SDK, given a `response` from `client.messages.create`, this line prints the values:

```python
print(response.usage.model_dump_json())
```